**Why a tool loop cannot stop at the first tool request**

Code that runs only the first tool Claude asks for can miss work. Asked to plan an outdoor tech meetup in London, Claude Sonnet 5.5 with `thinking={"type": "adaptive", "display": "summarized"}` concluded in a Claude Cookbook run that neither lookup depended on the other, so one response held two requests: `weather` for London and `news` for outdoor tech. Python code should iterate over all blocks of type `tool_use` and run each of them. This behavior is known as calling tools in parallel.

```python
for block in response.content:
    if block.type == "tool_use":
        print(block.name, block.input)
# weather {'location': 'London'}
# news {'topic': 'outdoor tech'}
```